Diego manages developer tooling at a game studio and wants outside contractors limited to a smaller model than staff get. The contractors share a group in Okta, but the rule he wrote for that group never seems to apply to anyone.

The Claude apps gateway, which signs developers in and applies managed policies by identity-provider group, can only match on groups it receives. Okta emits groups under two conditions: the `groups` scope is requested, and the Okta app's groups claim filter allows them. A scope is a category of information requested at sign-in. A gateway whose policies match on groups therefore requests it in `gateway.yaml`:

```yaml
oidc:
  scopes: [openid, profile, email, offline_access, groups]
```

The second half of Diego's fix is in Okta itself, where he checks that the app's groups claim filter lets `contractors` through, so that `match: { groups: [contractors] }` has something to match.